`/ai-governance-legal:use-case-triage [use case]` is a command in the `ai-governance-legal` plugin from Anthropic's claude-for-legal repository. It classifies an AI use case against the team's registry as approved, conditional or never, and it flags missing assessments.

```
/ai-governance-legal:use-case-triage "Sales team wants to use AI to score leads automatically"
```

The output gives the risk tier, a registry match or gap, the required conditions, and whether an impact assessment is needed.